A score tells a team about its Claude-powered app only if the app's own code produced the outputs being graded. Between the arrival of an input and the call to Claude, the app may assemble context, wire in tools and retry failed calls, and an eval needs to run each of those pieces. A runner (the script that executes test cases) that copies the system prompt and model string into a request of its own touches none of them. For that reason the claude-api skill's build-eval workflow tells the runner not to reconstruct the Claude API call itself.